**Configured headers and cross-origin redirects in Claude Code marketplaces**

Headers configured on a marketplace source or on a plugin entry do not follow a redirect to a different origin. This holds when Claude Code downloads a hosted `marketplace.json` and when it downloads the zip for a plugin with an `archive` source. If your server redirects either request to another origin, the redirected request carries none of those headers.